**Can my CI job open the MCP Inspector already connected to a server, without clicking through the UI?**

Yes, with a deep link. One navigation takes a script, a CI harness, or the CLI's `--print-handoff` to a connected MCP Inspector web client:

```
http://127.0.0.1:6274/?serverUrl=<url>&transport=http|sse&autoConnect=<token>
```

`serverUrl` is the MCP server's URL and must be `http:` or `https:`; a crafted `javascript:` or `file:` value is rejected. `transport` is `http` (the default) or `sse`. `autoConnect` is required: it is a cross-site request forgery (CSRF) gate and has to equal the per-launch session token, which only whatever started the Inspector's server knows. For scripted launches, pin a known token with the `MCP_INSPECTOR_API_TOKEN` environment variable.